`with_options()` is a method on the Anthropic Python SDK's client that lets you customize the HTTP client on a per-request basis. Give it an `http_client` argument holding a `DefaultHttpxClient`, the SDK's HTTP client class that preserves default configuration such as timeouts and connection limits. The `...` below stands for the settings that you choose, such as `proxy`.

```python
client.with_options(http_client=DefaultHttpxClient(...))
```